Marta, a postdoc in a soil microbiology group, came back from months of fieldwork and found that the desktop program she used for analyses with Claude was no longer running as a service. Her earlier chats and projects were all in it, and she wondered whether she had to start over.

The standalone Claude Science desktop app has closed. Claude Science has moved into Claude and is now something a person turns on there instead of a separate app. Because Marta used the desktop app before, she can add her earlier work to Claude at claude.ai/move-claude-science. A migration FAQ covers questions about the move. From then on, she runs her analyses with Claude Science inside Claude.